An engineer has written an improvement for Anthropic's Java client library on her own time. Before she opens a pull request, she wants to know what terms her code will carry once it is part of the project.

The CONTRIBUTING.md of the anthropics/anthropic-sdk-java repository, which holds the Anthropic SDK for Java, answers this under its License heading: "By contributing to this repository, you agree that your contributions are licensed under the Apache License, Version 2.0". The agreement comes from the act of contributing, so submitting her change means accepting that license for it. CONTRIBUTING.md points to the repository's `LICENSE` file, and she reads that file before deciding to send the patch.